**`client.beta().organization()` in the Anthropic Rust SDK**

`client.beta().organization()` is the beta namespace in the Anthropic Rust SDK that holds the methods for organization plugins, plugin marketplaces, academy enrollments, connectors, connector requests, connector request blocks and telemetry destinations. These methods call endpoints under `/v1/organizations/...`. Every one of them takes a params struct, such as `ConnectorListParams`, and awaiting the call gives back the type listed for that method. The `list` methods return `Page<T>`, where `T` is the item type.

```rust
// params: ConnectorListParams; returns Page<BetaConnector>
client.beta().organization().connectors().list(params).await
```